**After Claude refused and a fallback model answered, should I trim the history to what the original model wrote?**

Don't trim it by model. For preserved thinking, which governs reuse of Claude's thinking blocks, a switch you didn't code calls for the same handling as one you did: keep sending the whole conversation. That covers a fallback after a refusal, a server-side fallback, a router picking the model, and a turn taken by another provider's model. One case is special. A turn that contains a `fallback` block has its own rule about which blocks to leave out, so look that rule up before sending such a turn back. Also prepare for any switch to land on a model that doesn't accept system messages.